# How long a page cursor stays safe in Compliance API local session exports

Local sessions are sessions that run on users' machines, and the Compliance API returns them in pages. A walk is one pass through those pages, and the `page` parameter carries the cursor from each request to the next. The list endpoint and the messages endpoint treat an old cursor differently, and the difference matters whenever a walk has to pause.

A common reason to pause is a 503 of type `overloaded_error` reading "The local-sessions index cannot currently evaluate retention overrides for this page. Try again later." The retrieve and messages endpoints say `for this session` in place of `for this page`. Some retention or data-handling setting covering the requested sessions could not be evaluated yet. The cause lies in the data and settings of the organization that ran the session, not in load, so the condition can last for an extended period. A walk should not be held open for it.

**Messages cursors expire.** On `GET /v1/compliance/apps/sessions/local/{session_id}/messages`, cursors stop being valid 24 hours after the walk's first page. When this endpoint or the retrieve endpoint returns the retention 503, skip that session ID, finish the rest of the export, and retry the session on a later run. Begin its messages walk again with no `page` value.

**List tokens survive but can lose data.** The list endpoint still accepts a token that is more than 24 hours old. It re-evaluates the token against the current retention boundary, so a parked walk can skip sessions. Two approaches avoid that: restart later without `page`, or narrow the `created_at` window until the request succeeds and export the skipped range separately on a later run.